Tracing material through the parts made from it to the customers who received those parts depends on the lot or batch number, for which the MES or quality export is authoritative. Relating a machine to its downtime and maintenance history depends on the asset ID, for which the authority is the CMMS connector or maintenance export. Both pairings are set out in `join-keys.md`, the file that the `data-consolidate` skill of the Claude for Manufacturing plugin loads before joining plant data.